**My request log shows two Messages API calls, but Claude only used one tool. Is my loop sending a duplicate by mistake?**

A count of two is not by itself a sign of a bug. In Anthropic's example of a Messages API tool loop, a single tool call has two requests and two responses behind it, which matches what your log shows. A tool loop is the exchange of requests and responses between your application and the Claude API while Claude uses tools. To check that your two calls look right, compare them against the thinking example titled "Reading the requests of a Messages API tool loop". It follows both requests and both responses for one tool call, field by field.